# Preparing an existing tool for calls from Claude's code

This how-to takes a customer revenue tool that Claude already calls directly and readies it for programmatic tool calling on the Claude API. The feature needs the code execution tool (`code_execution_20260120` or later) and a supported model such as Claude Opus 4.8.

**1. Think of the tool as a function.** Claude sees it as a callable Python function and can place it in a loop, a conditional or a chain of calls without a model round trip at each step. The code may filter or aggregate the output, or write it to a file, and only the final output reaches the context window.

**2. Return a string that code can deserialize.** The reader of the result is now a script. A reply in this shape gives it JSON inside a string:

```json
{
  "role": "user",
  "content": [
    {
      "type": "tool_result",
      "tool_use_id": "toolu_01",
      "content": "[{\"customer_id\": \"C1\", \"revenue\": 45000}]"
    }
  ]
}
```

**3. Describe that format.** State in the tool description that the result is a JSON list whose items have a string `customer_id` and a numeric `revenue`. Parsing failures are fixed on these two sides: the returned string and the description.

**4. Look for forced tool choice.** The `allowed_callers` field lists who may call a tool. If it omits `"direct"` and `tool_choice` names that tool, the request fails with `invalid_request_error`. Add `"direct"` to `allowed_callers`, or take the tool out of `tool_choice` and let Claude call it from code.

**5. Test the tool alone, then turn on logging.** Exercise the tool independently before enabling programmatic calling, and record all calls and results so that the flow can be tracked.